**Q: New to Claude Code. People keep saying "add the marketplace first." What is a marketplace, some kind of store?**

In Claude Code, a marketplace is a catalog of plugins. Claude Code fetches the catalog from one of three kinds of location: a git repository, a URL, or a local path. Your company could keep its own marketplace in a repository, for example.

People tell you to add it first because registration comes before installation. Once a marketplace is registered on a machine, Claude Code can install plugins from it on that machine. Plugins are then identified together with the catalog they come from, in the form `plugin-name@marketplace-name`, such as `code-formatter@your-marketplace`.